The newer tokenizer in Claude Haiku 5.5 touches quantities and leaves formats alone. A Claude API request or response has a shape that doesn't depend on how text is split into tokens, so the tokenizer difference from Claude Haiku 4.5 calls for no restructuring. Token-based figures, including prompt counts, `max_tokens` budgets and cost estimates, do change. Separate Claude Haiku 5.5 changes can still require code edits: for example, a response can start with `thinking` blocks, so content blocks should be selected by `type` instead of by position.